One Claude Code revocation can reach credentials of several kinds, since revoking a subject cascades to all credentials delegated from that target regardless of type. The Claude Compliance API still reports a single kind for the event, and that kind refers to the target, not to the full set of revoked credentials. The value is `agent_proxy_key`, `runner_pool_key`, `runner_token`, `session_token` or `unspecified`, and it appears in the required `credential_type` field of the `claude_code_credential_revoked` activity returned by `GET /v1/compliance/activities`.